**Our customer-managed key is on GCP. I heard that `compartment_id` is something only AWS KMS users put in their key setup, so I can skip it. True?**

True for GCP, and for Azure as well. On those clouds Anthropic enforces the compartment binding automatically, so you do not need to reference the value in your key configuration.

`compartment_id` is a read-only attribute of the `anthropic_workspace` resource in the Anthropic Terraform provider, and it identifies the Workspace's encryption compartment. It matters when you configure an AWS KMS customer-managed encryption key (CMEK) that isn't bound to a user profile. In that case you reference the value in the KMS key-policy condition, which scopes the key to that compartment.